Vendor timelines are part of the post-quantum cryptography (PQC) migration advice that Michael Moore, Anthropic's Cybersecurity Lead, gave in "Seven security projects for defenders to start now" (December 18, 2026). He advises security teams to ask their vendors when they will migrate. His reason is that much of an organization's cryptography lives in products it buys.